**How big an audience does Pulpit AI's CEO think sermon content could reach?**

Michael Whittle, Founder and CEO of Pulpit AI, pointed to 5 million sermons delivered worldwide to 2 billion Christians every week. He gave those numbers in Anthropic's customer case study while talking about the company's work with Anthropic: "We're excited to continue our partnership with Anthropic to help pastors connect with their congregations. With 5 million sermons delivered worldwide to 2 billion Christians every week, the impact is enormous!" The figures are Whittle's description of weekly preaching around the world, not Pulpit AI's own usage numbers.